Meridian Connector for QuickBooks has four generic entity tools, whose names refer to an "entity" rather than to one specific QuickBooks record type: `create_entity`, `describe_entity`, `delete_entity` and `batch_entity_operations`. The plugin, which is listed on the Claude marketplace and works with QuickBooks Online, also offers `create_customer`, `deactivate_customer` and `create_tax_code_with_rates`.